A sync job that pushes a Claude organization's IP allowlist through the beta Admin API on a tight loop can run out of quota without altering a single range, because writes that change nothing are still counted. The organization has 60 write requests and 300 read requests available per minute, tracked apart from other Admin API endpoints. Once the job exceeds either number, the response is a 429, and the length of the pause is in `retry-after`.